**Who is speaking? Choosing the role for late information in the Claude Messages API**

Every message has an implied author. A `user` message counts as the end user's words. A `system` message counts as yours, the operator of the application. On models that support mid-conversation system messages, such as `claude-opus-5-6`, instructions in user turns are followed, but system instructions win when the two disagree. The cases below apply that rule.

| Situation | Placement | Reason |
|---|---|---|
| A new policy or persona begins after many cached turns | Appended `system` message | It should hold even if the end user asks for something else |
| A freshness note, session deadline or tool-availability change | Appended `system` message | It needs authority and changes too often for the cached prefix |
| Your application notices edited files, a flipped auto-approve setting, a different tool set, or a token budget below a threshold | Appended `system` message | These are operator-level facts |
| The user sends a follow-up during tool execution | `system` message after the next tool result | The input joins the work in progress |

The last row has an exception. On Claude Sonnet 5.5 and Claude Haiku 5.5, don't relay the follow-up with the `system` role. Add the user's words as a `text` block after the final `tool_result` inside the same `user` message. On a model such as `claude-opus-5-6`, the system message lets Claude absorb the follow-up without treating it as a new request to switch to.

The top-level `system` field also carries operator priority, but editing it mid-session causes a prompt cache miss. An appended system message gives the same priority without that miss. If your model lacks support for the feature, migrate to one that has it or use the top-level field.